**Titles versus token estimate: which beta does what?**

*I keep mixing up the two Claude API betas for the wait while Claude thinks. One gives labels, one gives a number?*

That's the split. Thinking titles show what Claude is working on. You request them with `display` set to `"titles"` in `thinking`, in place of summaries:

```json
"thinking": { "display": "titles" }
```

The fragment shows only the `display` field. Titles have two limits: only streaming requests receive them, and not every thinking block gets one, so your interface has to cope with untitled blocks.

The estimated token count is a separate beta. You stream it to show progress while Claude thinks. Pick titles when users want to know the topic, and the count when they want to see movement.